**Q: Our team is slow to call something an incident. Would the On-Call Kit's weekly handoff surface that?**

It would, under "Intake health". The `handoff` skill in Anthropic's On-Call Kit has Claude report the week's median and worst time from symptom onset to incident declared. The two timestamps come from different places: onset is taken from the alert/thread timeline, and declaration is taken from the incident record.

The skill says that if incidents routinely run 40 minutes before anyone declares one, that is the process finding of the week. Its rationale is that "you can't fix an intake path you don't measure."